**Switching schemas between turns has a cache cost**

An application might want a summary object on one turn of a Claude API conversation and a list of action items on the next, swapping the enforced response schema each time. The swap has a side effect: the conversation's prompt cache is invalidated. Every uncached input token adds to the wait for the first token, so the turn after the swap loses the benefit that caching gave. The cause is a mid-conversation change to the structured outputs format, and holding that format steady avoids it.